Picture a product with two customers, Acme and Globex, that have each linked their Claude organization to your app through Claude Platform OAuth (beta). The token returned for Acme's link can charge Acme and never Globex, and the reverse holds for Globex's token. If a person only signs in to your app with a Claude account, the token from that link charges no one. The deciding factor is the type of connection behind the access token: a customer's connection or a sign-in connection. Behavior can change during the beta.